`unbaselined` and `baseline_orphans` are the two info-level findings of the `owner-liveness-sweep` action in anthropics/claude-plugins-community. Both concern the baseline, the file recording each owner login's GitHub account id. `unbaselined` names a live owner that is not yet in the baseline; this is normal after new entries merge, and the owner is folded in via the `refresh` mode. `baseline_orphans` names baseline owners whose entries have left the corpus, and `refresh` prunes them.